A surf-forecast site has one helper function that builds the opening events for its Claude agent. The list works for the scheduled morning bulletin, but the same list is rejected when a visitor requests an on-demand forecast.

Both paths use a field named `initial_events` in Claude Managed Agents, but they accept different event types. A scheduled deployment's `initial_events` accepts `system.message`. The `initial_events` of a session create call does not: it takes only `user.message` and `user.define_outcome`. Since validation there is all-or-nothing, the single `system.message` rejects the whole request and no session is created.

The helper should leave that event out on the session path. Instructions that define behavior can live in the agent's `system` field. For a prompt specific to one session, pass `agent` as `{type: "agent_with_overrides", id, version?, ...}`, which overrides `system` for that session only.